**Q: My Artifact version download from the Compliance API has a file name ending in `.txt`, so the content is plain text, right?**

Not necessarily. On `GET /v1/compliance/apps/code/artifacts/{artifact_id}/versions/{version_id}`, the file name arrives in `Content-Disposition: attachment; filename*=utf-8''<name>` (RFC 5987 format). The `<name>` is `{artifact_id}-{version_id}.zip` for a ZIP archive. Everything else is named `{artifact_id}-{version_id}.txt`, whatever the content is, so the `.txt` extension tells you only that you didn't receive an archive.

To learn the type, read `Content-Type`. It is `application/zip` for a ZIP archive and otherwise the stored MIME type. The response also carries `Cache-Control: no-store, private`.